Who decides what a Claude Managed Agents agent may do at all? In the NVIDIA OpenShell reference in anthropics/claude-quickstarts, a person does. The upper limit on a kind of agent's access, known as its ceiling, "stays a human decision", and the tooling makes no attempt to work that limit out itself. This deliberate non-goal is stated in the architecture document of openshell-policy.